A developer testing a code-review bot wants to sit at her terminal and watch what the Claude agent does while it works. So far she has been rerunning a command that lists the session's events every few seconds.

The Anthropic CLI, `ant`, can show a live `stream` command's events as they arrive. She should pass `--format yaml` to the `stream` command and leave off `-r`, the short form of `--raw-output`, which prints string results without quotes.

Naming the format matters on older versions in particular: before `ant` 2.17.0, `stream` at a terminal with no `--format` opens the interactive `explore` interface. The YAML advice is for watching by eye. If she later has a script read the stream, it should use `--format jsonl`, because the `yaml` form of lists and streams changes in `ant` 2.17.0 to one YAML list.